Last week a hotel group gave Claude a new housekeeping tool. Its developer added the configuration in the cluster she normally works in and left the second cluster alone, assuming housekeeping traffic would go to the one that knew about it. Now the tool answers some of the time.

A Claude Enterprise MCP tunnel doesn't divide traffic by tool. When the tunnel has several installs, meaning separate copies of the tunnel stack on different clusters or hosts, any connected tunnel client can receive a request. A housekeeping call can therefore arrive at either cluster.

The fix is to give each install the same routes, so she adds the housekeeping route to the second cluster as well and treats later route changes the same way. Each MCP server must also accept requests for sessions that started through another install.